How efficacy is measured, how safety is monitored and how adverse events are handled are all covered in one part of a protocol drafted with Anthropic's clinical-trial-protocol skill. Adverse events and serious adverse events get 300 lines (8.3), safety and other assessments get 200 (8.2), and efficacy assessments get 100 (8.1). All three belong to Section 8, "Study Assessments and Procedures," which targets 800 lines. The Step 4 subskill generates it, following `references/04-protocol-operations.md` in the life-sciences GitHub repository.